A technical writer, Amara, is preparing an internal catalogue of the add-ons her company uses with Claude. For each one she records how many tools it offers and how they are organized, so colleagues can scan the entry quickly.

For the Elastic Cloud Serverless plugin, which connects Claude to an Elastic Cloud Serverless project, the Claude marketplace listing shows 21 tools. Their names fall into two groups by prefix. Fourteen begin with `platform_core_`, and seven begin with `platform_workflows_`.

One example from each group shows the pattern:

```
platform_core_search
platform_workflows_get_workflow
```

Amara adds a note that the prefix alone does not separate workflow tools from the rest. Some names in the group of 14 also mention workflows, such as `platform_core_execute_workflow`. Her entry reads: 21 tools in total, 14 under `platform_core_` and 7 under `platform_workflows_`.